Suppose a team migrates its agents from the hosted Claude Managed Agents service to its own self-hosted server and wants them to retain web access. Or suppose it builds an agent that must investigate a subject or consult up-to-date documentation. Both needs are met by the same feature on self-hosted Claude Managed Agents: the web tools, `web_search` for running searches and `web_fetch` for reading pages.